**Q: I've just installed Claude for Manufacturing. When it builds a quote, does anything look at whether we can actually deliver on time?**

Yes. The quote-build skill in Anthropic's Claude for Manufacturing plugin includes a reference file, `date-and-load.md`, devoted to that check. It instructs Claude to read the plant's planning or schedule export, meaning the data pulled from the system where the shop's booked work is planned, and to answer one question: "given what is already committed, can this job be delivered by the requested date?" The check therefore sets the new job against work the shop has already promised, instead of treating the machines as empty. The plugin is a reference implementation that is not actively maintained and is provided as is, without warranty.